**Q: Which OAuth scopes do I request to work with Zoom Phone setting templates?**

Four base scopes cover the four setting template endpoints listed in the Zoom plugin's granular scopes reference, a file in the GitHub repository anthropics/knowledge-work-plugins. Each one is used with either the `:admin` or the `:master` suffix:

- "Add a setting template": `phone:write:setting_template`
- "Get setting template details": `phone:read:setting_template`
- "Update a setting template": `phone:update:setting_template`
- "List setting templates": `phone:read:list_setting_templates`

A complete scope looks like `phone:write:setting_template:admin` or `phone:read:list_setting_templates:master`. Reading one template's details and listing all templates are both `read` actions, yet they name different resources.